Drawing up an ownership chart for a hotel chain's booking assistant, a developer needs to fill the vendor column: which protections does she get without building them?

The assistant reaches internal MCP servers through a Claude Enterprise MCP tunnel, where a proxy in the hotel's network receives Claude's requests. Under the shared responsibility model, Anthropic handles three tasks:

- It restricts tunnel access so that only Anthropic can send requests.
- It validates the organization's server certificate against the organization's certificate authority (CA) before sending requests to the proxy.
- It sends Claude's requests only to tunnels that the organization owns.

Signing callers in to the MCP servers is not on that list. A system between Anthropic and the proxy can still inject requests despite the access restriction, so her own column needs OAuth on each MCP server.